**Does the undated model ID protect me from a retirement?**

*I deliberately wrote `claude-opus-4-5` and `claude-sonnet-4-5` in our config, without the date suffix, so we wouldn't be hit when the dated versions retire. We're safe, yes?*

You aren't. Each of those is the same model's ID without a date, and both retirements include it.

- `claude-opus-4-5` retires together with `claude-opus-4-5-20251101` (Claude Opus 4.5), on January 22, 2027 on the Claude API.
- `claude-sonnet-4-5` retired together with `claude-sonnet-4-5-20250929` (Claude Sonnet 4.5), on November 30, 2026 on Anthropic-operated platforms.

Dropping the suffix changes nothing about the schedule, and requests to a retired model fail. Replace the Sonnet entry with `claude-sonnet-5-6`, and the Opus entry with `claude-opus-5-6` or `claude-opus-5-5`.